**Q: I swapped `Messages.New` for `Messages.NewStreaming` and kept `stream, err :=`. The Go compiler complains about the assignment. What did I miss?**

`client.Messages.NewStreaming` in the Anthropic Go SDK returns a single value, the stream, so there is no `err` to assign. Its arguments are unchanged: a context and an `anthropic.MessageNewParams`, exactly as for `client.Messages.New`.

```go
stream := client.Messages.NewStreaming(context.TODO(), anthropic.MessageNewParams{
	Model:     anthropic.ModelClaudeOpus5_6,
	MaxTokens: 1024,
	Messages:  messages,
})

for stream.Next() {
	event := stream.Current()
	fmt.Printf("%+v\n", event)
}

if stream.Err() != nil {
	panic(stream.Err())
}
```

`stream.Next()` advances the stream and `stream.Current()` gives you the event it landed on. Failure checking moves to the end: call `stream.Err()` after the loop finishes.